**One control has six stored attestation activities. Compare all six with the Security posture result?**

Only one. After removing what the set-aside rules exclude, group the organization's remaining Activity Feed attestation activities by security control and keep the newest by `created_at`. Each control ends up with one activity or none.

That activity and the control's entry in the Compliance API Security posture response then fit exactly one row of a 17-row decision table, and the row gives a verdict of Match, Expected, or Look into. Two details trip up implementations. A `null` `state` is treated as `in_force`. And the last row catches any combination that the other rows miss: its verdict is Look into, and the action is to flag it for review once.